**Checks happen per call, not per script**

Suppose a script makes five tool calls and one of them needs a human's confirmation. That one call won't begin until you allow it, and the only code forced to wait is the code that uses its result. This per-call treatment is how permission policies work with async tools, the Claude Managed Agents feature in which the agent calls its tools from scripts. Managed Agents is in beta and uses the `managed-agents-2026-04-01` header.